`src/managed-agents-webhook.ts` handles incoming webhooks in the Slack × Claude Managed Agents quickstart (anthropics/claude-quickstarts). It works in three stages: it calls `beta.webhooks.unwrap`, filters by metadata, and then calls Slack's `chat.postMessage` to post the agent's reply. A separate file, `skill.md`, carries the project's written guidance, which consists of the mental model, gotchas, a setup checklist and debugging help.